A moving company's quote assistant validates every Claude API response before saving it, and one rule requires the reasoning summary to contain at least one character. Occasionally a perfectly good quote from Claude Opus 5.6 is rejected, with no refusal, error or cutoff in sight.

The rule is too strict. A thinking block, which holds Claude's reasoning, can lack its summary even in a response that ends normally, so the `thinking` field must always be allowed to be an empty string. The block stays valid if it has a `signature`, the field containing the full thinking in encrypted form.

Such a block goes back as usual: the response's `content` is added to `messages` unchanged, as one assistant message. That is required when returning tool results and recommended on later user turns. Placeholder text isn't needed, since text added to an empty block is ignored.